A retail chain exposes its stock lookup and store hours tools to Claude, and it is about to add a returns tool with a third hostname. The developer issued the server certificate with the two existing hostnames listed and would like to avoid editing the list for every new tool.

When an organization issues the server certificate for an MCP tunnel in Claude Enterprise, the Subject Alternative Name, the certificate field that lists the names it covers, can take either of two forms. One is a DNS name for each route's hostname. The other is this wildcard, which covers all routes:

```
*.<your-tunnel-domain>
```

The current certificate has no name for the third route, so it won't meet the requirement once that route exists. The developer can reissue it with all three hostnames, or reissue it with the wildcard, substituting the tunnel's own domain for the placeholder.